**Order of messages after Claude asks for a tool (Python SDK, thinking on)**

*Results first and then Claude's reply, or the reverse? And do I copy all of the reply?*

Claude's reply goes in first, and it goes in whole. Append `response.content` as an assistant message, then append a user message holding the tool results:

```python
messages.append({"role": "assistant", "content": response.content})
# ...run the tools and build results...
messages.append({"role": "user", "content": results})
```

Passing `response.content` as it is carries every block back, including the thinking blocks, with no changes. That matters on the Claude API because thinking blocks that a tool loop has edited or rebuilt cause a 400 error. Sending the complete content means that you never reconstruct those blocks by hand.